**Choosing between a deck and a team document in Claude**

When the goal is a presentation that can be shown inside Claude, saved as a PowerPoint or PDF file, or sent over to Google Slides, the feature to use is Claude Slides. When the goal is written material that teammates will read, leave comments on and revise in place together with Claude, the fit is Claude Docs. Each is an artifact type, meaning it opens next to the chat. Enterprise organizations get them if an Owner has them turned on.